The Skill tool in Claude Code gained reach over built-in slash commands in version 2.1.108. From that release, the model working in a session can discover and invoke built-in commands such as `/init`, `/review` and `/security-review` through the Skill tool. Version 2.1.108 also made `/undo` an alias for `/rewind`, so the two names refer to the same command.